A marketing analyst keeps two years of campaign results in BigQuery datasets. She wants to query those tables and draw findings from them, and she wonders whether Claude's plugin marketplace has anything built for that job.

The entry that matches is BigQuery Data Analytics, a plugin made by Google LLC. Its listing describes its purpose in one sentence: "Connect, query, and generate data insights for BigQuery datasets and data." That covers the three things she needs, which are reaching her datasets, running queries against them, and producing insights from the data.

To find it, she opens the listing at claude.com/marketplace/plugins/bigquery-data-analytics. The page names Google LLC as the maker and includes a "View source" link to the plugin's source.